Concurrent lead-and-subagent work, where a Claude Fable 5.1 lead agent carries on while the subagents it delegated to are still running, pays off in time. On coding tasks it brings down the average time to completion, while quality, token usage, and cost stay similar. The gain is an average across runs: Claude Fable 5.1 frequently waits for its subagents anyway, and the improvement comes from the runs in which it moves on to something else.